# Decision Guide: What the Zoom Webhook Handler Does With Each Request

The basic Express.js webhook server in the Zoom plugin's example, found in Anthropic's knowledge-work-plugins repository, settles each `POST /webhook` request by working through a fixed series of questions.

**Is the event `endpoint.url_validation`?** If `event === 'endpoint.url_validation'`, the request is Zoom's CRC (Challenge-Response Check). The handler answers it through `handleCRC` and returns, and no signature check takes place first.

**Are both signature headers present?** All other events go to `verifySignature`, whose purpose is to establish that Zoom really sent the request. It relies on two headers and gives up when one is missing:

```javascript
const signature = req.headers['x-zm-signature'];
const timestamp = req.headers['x-zm-request-timestamp'];

if (!signature || !timestamp) {
  console.error('Missing signature headers');
  return false;
}
```

**Is the signature valid?** When `verifySignature` returns false, for missing headers or for a mismatch, the handler sends status 401 with the body "Unauthorized" and never processes the event.

**Which data does the event carry?** A verified request moves on to `handleEvent(event, payload)`, and the individual handlers read from `payload.object`:

| Event | Fields read |
|---|---|
| `meeting.started` | `id`, `uuid`, `topic`, `start_time` |
| `meeting.ended` | `id`, `uuid`, `topic`, `duration` (minutes) |
| `meeting.participant_joined` | `participant`, with its `user_name` |

A meeting's start time is therefore read in the `meeting.started` handler, its length in the `meeting.ended` handler, and a joining person's name from `participant.user_name`.

**What is sent back?** Once `handleEvent` has been called, the handler responds with status 200.